**When may a second summary request go out?**

An application that summarizes a Claude conversation while turns keep arriving has to hold back further summary requests until the current one is swapped in or has failed. Finishing without a compaction block counts as failing. From that moment nothing is outstanding, so the application can send a fresh request. A Python program that tracks the open request in a variable named `pending` resets it to `None` and tests `pending is None` before submitting again. This behavior belongs to background compaction, also called async compaction, a Messages API beta on select models that requires `compact-2026-09-04`.